Citing by block, where a citation spans one or more whole text blocks supplied by the developer, appears in two places in the Claude API. One is the search results feature, in which a `search_result` block lists text blocks in its `content` array and each citation identifies a range of them. The other place that follows this block-based model is custom content documents in the Citations feature.